Every request that Nadia, a graduate student, makes in Claude Code this morning stalls the same way. She asks Claude to open her analysis script, then to run it, and each time a notice says `Claude can't use tools in its working folder`. Rephrasing the request hasn't changed anything.

Three Claude Code messages share one recovery step:

- `can't be verified and was not run`
- `Claude can't use tools in its working folder`
- `Claude couldn't use a tool in its working folder`

If any of them keeps happening, start a new session in the place that the message suggests. The condition is repetition, and Nadia has now seen the notice several times. She rereads the full message to find the place it suggests and begins a new Claude Code session there.